Hovering over a point without clicking is the only use that the Claude Messages API describes for the computer toolset's cursor-moving action. In any other case, its description says to use a click action directly. The action places the cursor at an (x, y) pixel coordinate supplied in a `ComputerMouseMoveInput`, and its name is `mouse_move`.

```
input: ComputerMouseMoveInput
name: "mouse_move"
toolset_name: "computer"
```